**Uploading and listing files with the Claude API**

To put a new file into the Claude Files API, a client sends POST. To see the files, it sends GET. Both requests go to one address, `/v1/files`, so only the method tells them apart. The POST form is the operation named Upload File, and the GET form is the operation named List Files.